**Q: Why bother with a personal commitment about AI? It seems like a nice gesture with no practical use.**

The AI Fluency for Students course on Claude Academy gives it a practical purpose: a personal commitment to responsible AI use helps you navigate ethical complexities. This is one of the key takeaways of Lesson 5, "Being the human in the loop."

The course also gives the commitment a concrete form. It encourages you to create a personal AI collaboration policy that reflects your values and sets out when you will and won't engage with AI, how you will use it for learning, what you commit to on transparency, and how you will keep your skills sharp.